The zoom-oauth skill is a reference on Zoom authentication inside the partner-built Zoom plugin for Claude, kept in the GitHub repository anthropics/knowledge-work-plugins. It asks developers to pick one of four OAuth flows. Server-to-Server (S2S) OAuth handles backend automation on your own account. User OAuth serves SaaS apps that other users authorize. Device Flow is for devices without browsers, and the Chatbot flow is only for Team Chat bots. The skill states that its guidance is based on Zoom OAuth API v2 (2024+).